Two founders of a craft-brewery ordering platform agree that they want an agent to work through distributor reorders. They disagree about where it should live. One already operates a long-running worker and wants the agent inside it. The other would like to have no agent process to look after at all.

Anthropic has an option for each preference. The Claude Agent SDK is for building agents that run in a process the developer operates, which fits the first founder's worker. Claude Managed Agents runs agents in Anthropic's managed infrastructure, which fits the second founder's wish. Neither choice means writing the loop by hand, because both provide the agent loop, tool execution and runtime. The founders therefore settle one point first: if the agent runs in their own process, they build with the Claude Agent SDK, and if Anthropic hosts it, they use Claude Managed Agents.